Before Claude for Android can answer a question like "How active have I been this week?" from real data, the phone needs the hub that Claude reads health information from. A person who has never configured that hub can find it among the device's settings or install it from the Google Play Store under the name Health Connect. Setting it up does not lift the other requirements: the feature is in beta, restricted to US users, offered on Pro, Max, and Ultra plans only, and dependent on Android 14 or later.